**Already have the audit scope. Must I add compliance scopes to see the attester's identity?** *I'm pulling Security posture data for our Claude Enterprise organization and want the person behind each attestation.*

Nothing extra is needed. On an Enterprise Admin API key, `read:org_audit` is sufficient on its own to read who made a Security posture attestation. One condition applies: the key sees that detail only where the endpoint returns it for the organization, so holding the scope doesn't guarantee it appears for every organization. The pair `read:compliance_user_data` plus `read:compliance_org_data` is the alternative route for keys that lack `read:org_audit`, not an additional requirement for keys that have it.